**One annotation for both the user and the model**

A person who records a workflow for Claude wants confirmation that the correct element was captured. Claude, when the recording is later supplied as context, needs to see precisely where each action took place. Anthropic's computer and browser use best-practices article (May 13, 2026) meets both needs with a single annotation, a colored circle at the click location. Since the live interface contains no such circle, Anthropic advises telling Claude in the playback prompt that the marker is only an artifact of recording.